**A teammate says that if we name one of our project skills `verify`, Claude Code tells Claude to run it before committing. Is that real?**

Yes, from Claude Code 2.1.286 onward. That release improved the commit guidance that Claude Code gives to Claude: when your project skills or your user skills include one named `verify`, Claude is told to run it right before committing. The guidance depends on a skill with that name being present in one of those two places. It also carries two exceptions, since docs-only commits and tests-only commits are left out of the instruction. Your teammate's description holds for any commit that is neither docs-only nor tests-only.